An analyst at a sports-statistics startup shares a laptop setup full of environment variables from several projects. Before launching a batch of match summaries with the `ant` CLI, she wants to know that the calls to Claude will really go through Amazon Bedrock. So far she has been sending a test message and hoping.

`ant auth status` gives the answer. It needs the same Bedrock region setting as the real command, so with the environment variable approach she runs:

```bash
ANTHROPIC_BEDROCK_REGION=us-west-2 ant auth status
```

In the output, she looks for the `Bedrock` row and confirms that it is marked `(active)`. The check is useful because settings such as `ANTHROPIC_API_KEY`, `ANTHROPIC_AUTH_TOKEN` or an `ant` profile take precedence over the region and can send requests elsewhere.